Each time Grace opens a new chat with Claude about her biggest customer, she attaches the same stage definitions and last quarter's deck, then explains again how she wants sources cited. By the fifth chat of the week it feels like paperwork.

A Claude project removes the repetition. A project brings together the files she uses repeatedly and the instructions she wants Claude to follow each time. Every chat she starts in the project uses them, so nothing has to be attached or explained again. Projects suit any sales work that relies on the same files and instructions: a territory, a key account, a product line, or renewals. Grace sets one up for her key account, adds the files and instructions once, and from then on starts new chats about that customer inside the project.